**The Authorization header on Create Invite requests**

`Authorization: Bearer $ANTHROPIC_API_KEY` is the header that authenticates Anthropic's example call to the Claude API's Create Invite endpoint, POST `/v1/organizations/invites`. The API key follows the word `Bearer` as a bearer token, and in curl it is taken from the `ANTHROPIC_API_KEY` environment variable:

```bash
-H "Authorization: Bearer $ANTHROPIC_API_KEY"
```

Some invites need extra permissions. In a Claude Enterprise organization, inviting with the `managed` role requires the `write:rbac_groups` scope in addition to `write:members`.